A museum's visitor-services group edits its exhibit-label instructions for Claude wherever it happens to be working. The curators changed their copy on claude.ai, the app developer changed the one behind the Claude API, and nobody can say which is authoritative.

These instructions are an Agent Skill: a directory holding `SKILL.md` plus any bundled files. The fix is to name one home for its source files, and that home should be Git. The directory maps naturally onto a single Git-tracked folder, so moving it takes no restructuring.

Git as the single source of truth matters most in a case like the museum's, because custom Skills do not sync between the Claude API, claude.ai and Claude Code. Edits go into the repository first. Each surface then gets its own upload from that folder, through a synchronization process that the museum implements itself.